# Worked Example: An Unprofessional Review Comment in claude-code-action

Suppose a contributor to Anthropic's GitHub repository anthropics/claude-code-action leaves a pull request comment in inappropriate language. The repository's Code of Conduct describes how such a case can be handled.

**The comment itself.** Community leaders have the right and responsibility to remove, edit or reject a comment that is not aligned with the code, and the same power covers commits, code, wiki edits, issues and other contributions. As the people charged with clarifying and enforcing the standards, they will take appropriate and fair corrective action and will give their reasons for a moderation decision when appropriate.

**If leaders treat it as a Correction.** This first level covers inappropriate language or other behavior deemed unprofessional or unwelcome. The contributor receives a written warning in private, which makes clear the nature of the violation and why the behavior was inappropriate. Leaders may also request a public apology.

**If leaders treat it as a Warning.** The second level addresses a violation through a single incident or series of actions. The warning carries consequences for continued behavior. For a specified period the contributor has no interaction with the people involved, including unsolicited interaction with those enforcing the code, in community spaces or on external channels like social media. Breaking those terms may lead to a temporary or permanent ban.

**What the code lists as positive behavior.** Its examples include accepting responsibility, apologizing to those affected by a mistake and learning from it. The others are showing empathy and kindness, respecting differing opinions, viewpoints and experiences, giving and gracefully accepting constructive feedback, and focusing on what is best for the overall community and not just for individuals.